Users of MYOB, NetSuite or Xero should probably read report rows with the same care that QuickBooks calls for: Anthropic's Small Business plugin says the discipline "almost certainly applies" to them. It also says that nothing in its list of QuickBooks gotchas has been verified against those three systems. The list covers a single connector's behaviour and expresses no preference for or against QuickBooks. It is kept in `small-business/shared/quickbooks-report-traps.md`.